The Post-hoc Analyzer agent in the skill-creator plugin begins with a step called "Read Comparison Result". It opens the file at `comparison_result_path`, which holds the output of the blind comparator, the agent that chose between outputs A and B. From that file it notes the winning side, the reasoning and any scores. It also works out what the comparator valued in the output that won.